A cache breakpoint, set with `cache_control` for prompt caching on the Claude API, can't go on a thinking block. Trying it returns a 400 `invalid_request_error`:

```text
messages.{i}.content.{j}.thinking.cache_control: Extra inputs are not permitted
```

The breakpoint belongs on a block that comes later. Claude's thinking ahead of that block is cached along with it, so moving the breakpoint doesn't leave the thinking out.